The finished `proof.md` of a math-proof siege run is built from the strongest commit result, one of the `DIR/r3_q*.answer.md` files in the run directory. The draft serves as the basis instead when no commit query improved on it or when there are no results at all. Gaps reported by the verify query are repaired where possible, and each concrete computational claim relied on is checked with `python3`. Before writing, the judge sub-agent keeps the old draft as `DIR/judge/finalize_previous_proof.md`. All of this is the FINALIZE BRIEF of `/math-proof:siege`, in the math-proof Claude Code plugin.